Fewer support requests and faster onboarding follow when Claude Cowork users can reach their everyday tools from the first day of an enterprise rollout. A company whose staff work in Slack and M365, or in Google Workspace, wants Claude to be able to search, read and act on the data held there. The feature that provides this is connectors. Admins set them up under the organization's connector settings in the admin console, starting with the tools where work already happens.